# Decision guide: setting headers when an srt-proxy request might be plain HTTP

A decider is the process that approves requests for `srt-proxy`, the Anthropic Sandbox Runtime HTTP proxy. Before it attaches headers to an allow verdict, it needs to know whether the request was read inside a TLS-terminated tunnel.

**Does the `req` frame have `sni`?** The field holds the server name that the client sent, and it appears only for requests inside a terminated tunnel. If it is there, the request is not plain HTTP.

**If `sni` is absent, check `port`.** Two kinds of request lack the field: plain HTTP, and TLS from a client that sent no server name, for instance one that connected by IP address. Absence alone proves nothing. The frame carries no scheme field, which leaves `port` as the only thing that distinguishes the two.

**If the request is plain HTTP, pick one of two routes.** Either allow it without setting headers, or have the host start the proxy with `--plaintext-header-set`. Otherwise an allow that sets headers is refused: the client gets 403 with `X-Deny-Reason: plaintext_header_set`, and nothing goes upstream. The rule has two purposes. A credential never travels in cleartext, and a request never leaves without a header that its allow depended on.

**If a credential is going out, work out its scheme.** The verdict's `cred` field names a class and `credential` holds the value.

- By default the proxy sends `Authorization: Bearer <value>`.
- For a class listed in `--basic-credential-class`, it sends `Authorization: Basic <value>`, so the value must already be the base64 of `user:password`.
- For class `github` on a request to `github.com`, it uses HTTP Basic with `x-access-token` as the user.